HIPAA readiness is one of the data handling statuses recorded for a Claude API feature, next to zero data retention. For the feature that links Claude's claims to exact passages in the documents sent with a Messages API request, the HIPAA status is eligible on `/v1/messages`. That feature is called citations.